Callers to a bike-rental phone line hate dead air, so its developer has always run the assistant with thinking switched off. The assistant checks dock availability through tools, and it is now moving to Claude Sonnet 5.5.

The replacement on Claude Sonnet 5.5 is the `between_tools` thinking type. It runs the model without up-front thinking, meaning no reasoning phase before it starts to respond, and it is the lowest thinking setting this model offers. Integrations that run with thinking off today should switch to it:

```text
thinking: {"type": "between_tools"}
```

The developer also has to check effort, the setting that controls how much the model thinks. The Claude API accepts `between_tools` only at `high` effort or below. Combining it with `xhigh` or `max` effort returns a 400 error, so up-front thinking can't be turned off at those two levels.